An in-house lawyer set up her legal assistant months ago by answering a long series of questions. Now one detail has changed, and she would rather not repeat the whole interview or open a configuration file and edit YAML by hand.

The corporate-legal plugin in Anthropic's GitHub repository anthropics/claude-for-legal includes a skill for this case, `/corporate-legal:customize`. It changes one thing in the corporate practice profile, the record that the cold-start interview wrote, and leaves the interview itself alone. The skill is meant for requests like "change my [thing]", "update my profile", "edit my config" or "customize". Its argument hint reads `[section name, or describe what you want to change]`, so she can name a section of the profile or put the change in her own words.

```
/corporate-legal:customize
```